On launch morning, the new learning widget at a catering company's head office shows a blank panel. The request for Claude Academy records succeeded, yet nothing rendered, and the developer suspects her parser.

The response shape settles it. The Admin API's enrollments list wraps results in a `data` array and places a `next_page` field beside it, which is `null` when a response like this one fits on a single page:

```json
{
  "data": [
    { "type": "academy_enrollment", "id": "acen_01HXYZABCDEFGH" }
  ],
  "next_page": null
}
```

The enrollment above, one member's record in one course, is shortened to two fields. The parser must read the records from `data`. If `data` is empty on an unfiltered listing, no enrollments count toward the organization, and the widget can say so in place of a blank panel. The endpoint is for Claude Enterprise organizations without HIPAA readiness enabled, using an Enterprise Admin API key with the `read:academy` scope.